An editor at a trade magazine asks Oksana, the in-house developer, for a summary card whenever a delegated fact-checking job finishes: what was asked, what came back, how long it took. Oksana was about to wrap everything in her own timers and counters.

The TypeScript Agent SDK returns those values already. When the `Agent` tool's subagent finishes, `AgentOutput` has `status: "completed"` and carries `agentId`, `prompt`, `content` (an array of text blocks with optional `citations`), `totalToolUseCount`, `totalDurationMs`, `totalTokens` and `usage`.

```typescript
import type { AgentOutput } from "@anthropic-ai/claude-agent-sdk/sdk-tools";

function card(out: AgentOutput) {
  if (out.status !== "completed") return;
  console.log(out.prompt, out.totalDurationMs, out.totalToolUseCount);
  console.log(out.content.map((block) => block.text).join("\n"));
}
```

Seven fields are optional and need a check before use: `agentType`, `resolvedModel`, `modelsUsed`, `toolsUsed`, `toolStats`, `worktreePath` and `worktreeBranch`. Note that `usage` and `totalTokens` describe the subagent's final API request, not the whole run.